Logs or state that a plugin hook saves on a user's device can end up readable by the administrator of an SSH host. Claude Desktop includes such files in its copy for a remote session if the hook stored them in the plugin's `hooks` directory. They then remain for no less than 30 days after the copy was last used, and for good if that host never gets another session. Plugin authors avoid this by writing to a location outside the plugin's directory, such as `${CLAUDE_PLUGIN_DATA}`.